An engineering archive wants Claude to answer questions about decades of scanned drawings and reports. Before planning the import, the developer needs two numbers: how large one upload may be, and how much the company can keep stored in total.

Claude Platform's Files API, which holds uploads that Messages API requests reference by `file_id`, sets both limits. A single file can be at most 500 MB. Total storage is 1 TB per organization.

These figures shape the import script. A check before each upload can reject anything over 500 MB, so a 700 MB bundle of scans has to be split into smaller files first. Since the 1 TB applies to the organization, the archive's plan should also count files uploaded by the company's other applications. In the TypeScript SDK, the object returned by `client.files.upload` reports each file's size in `size_bytes`, which the script can total.